# Rollout Checklist: Shipping a Cleanup Reminder for Claude Memory

Use this list when files pile up in the `/memories` directory of an application built on the Claude API memory tool (`memory_20250818`), where your handler executes the file commands Claude requests.

1. **Confirm that clutter exists.** The tool description already instructs Claude to keep the directory organized. Add a reminder only if messy files appear anyway.

2. **Consider narrowing scope.** The other optional lever limits what is saved: "Only write down information relevant to \<topic> in your memory system."

3. **Add the note to your prompt.**

   ```text
   Note: when editing your memory folder, always try to keep its content up-to-date, coherent and organized. You can rename or delete files that are no longer relevant. Do not create new files unless necessary.
   ```

4. **Test `rename`, since the note invites it.** It moves or renames files and directories alike.

   ```json
   {"command": "rename", "old_path": "/memories/draft.txt", "new_path": "/memories/final.txt"}
   ```

   The recommended result here is `Successfully renamed /memories/draft.txt to /memories/final.txt`. Check that an occupied destination survives untouched and that `/memories` is refused as `old_path`.

5. **Test `delete`, which the note also invites.**

   ```json
   {"command": "delete", "path": "/memories/old_file.txt"}
   ```

   Expect `Successfully deleted /memories/old_file.txt`. Sending the same call again should produce `Error: The path /memories/old_file.txt does not exist`.

6. **Point `delete` at folders.** A subdirectory should vanish with all of its contents. The root is the exception: Claude's tool description says that directory can't be deleted, so your handler should reject the attempt.